**The cost-to-intelligence frontier on Claude Platform**

The cost-to-intelligence frontier describes how spending and quality trade against each other. Claude Platform lets a developer pick the model, the effort level and the architecture separately for each request, so a workload can sit almost anywhere on that frontier. Levers come in two kinds. Free wins, such as prompt caching and token hygiene, cut cost while quality stays the same, which brings a workload closer to the frontier. Tradeoffs, such as model choice, effort and output caps, exchange cost for intelligence, and only they move a workload along the frontier.